**Using one skill on several computers and in claude.ai**

Someone who wrote a skill in Claude Code on one machine and wanted it in claude.ai, or in Claude Code on another computer, gained a direct route on January 5, 2027. Version 2.1.359 let the skill be uploaded to the person's claude.ai account, whether it was a personal skill or one belonging to the project. Later local edits to a saved skill triggered a notice, and a single keypress applied the update. Both the upload and the update used the same shortcut: Ctrl+Y, with the upload starting from `/skills`.